# Decision guide: getting JSON out of a Message Batch request

Each request sent to Claude Platform's beta Create a Message Batch endpoint (`POST /v1/messages/batches`) has its own `params`. Three parameters there relate to structured output, and one of them is on its way out.

**Your own code must perform an action or a lookup.** Define a client tool in `params.tools`. Workflows that run client-side tools and functions are the first use for tools. A definition has a `name`, a `description` (optional but strongly recommended) and an `input_schema`, the JSON schema for the input the tool accepts:

```json
{
  "name": "get_stock_price",
  "description": "Get the current stock price for a given ticker symbol.",
  "input_schema": {
    "type": "object",
    "properties": {
      "ticker": {
        "type": "string",
        "description": "The stock ticker symbol, e.g. AAPL for Apple Inc."
      }
    },
    "required": ["ticker"]
  }
}
```

**You want a particular JSON structure, with nothing to run.** Tools also apply here. More generally than function calling, they can be used whenever you want the model to produce output in a specific JSON shape, and `input_schema` describes that shape.

**You want to give a schema for the response format itself.** Use `output_config.format`, the parameter for structured outputs.

**Existing requests set `output_format`.** Migrate them. That parameter is deprecated, `output_config.format` is its replacement, and a future release will remove it.

| Need | Parameter in `params` |
|---|---|
| Run a client-side function | `tools` |
| Produce a chosen JSON structure | `tools` or `output_config.format` |
| Replace `output_format` | `output_config.format` |